Keiko, a cloud engineer at a travel agency, reaches Claude through Claude Platform on AWS. She wants to bring the agency's pending S3 bucket into service and keeps hunting for an identifier that begins with `estrg_`. On her platform the ID takes a different form. The bucket is External Storage, a beta feature in which Anthropic writes inference data to a bucket in the organization's own cloud account. Through Claude Platform on AWS, External Storage whose `provider_config.type` is `aws` has its bucket ARN as its ID:

```
arn:<partition>:s3:::<bucket_name>
```

Here `<partition>` is the partition of the region where the bucket is located. Keiko supplies that ARN as `external_storage_id` when she calls the Activate External Storage method, `POST /v1/organizations/external_storage/{external_storage_id}/activate`.